**Q: Can't export a transcript, can't publish an artifact, can't even file a bug report. What happened?**

If your Claude Enterprise organization has the HIPAA configuration applied, that is by design. The configuration brings Claude Code and Cowork sessions on a member's own computer (local mode) under the Business Associate Agreement, and while it is applied, these features that send session content out are not available:

- Publishing and sharing artifacts, including public links
- Session transcript export from Claude Desktop
- Uploading files from a Claude Code session to a member's Claude account
- Feedback, bug reports, ratings, and surveys
- Crash and error reports to third-party tools

An Owner has no setting that restores them. OpenTelemetry export to your organization's own monitoring tools does stay available, but the agreement doesn't cover it.